Claude Opus 4.5, Claude Sonnet 4.5, Claude Sonnet 4 and Claude Haiku 4.5 each have a 200K-token context window and a max output of 64K tokens. Claude Opus 4.1 and Claude Opus 4 have the same 200K context but a max output of 32K tokens. Four of these six models are retired except on certain cloud platforms: Opus 4.1, Opus 4, Sonnet 4.5 and Sonnet 4. Opus 4.5 and Haiku 4.5 are not marked as retired.